**Does any Claude Platform workspace work for an AWS KMS key, or are there rules about which one I pick?**

There is one requirement and one recommendation. The requirement is that the workspace retains data. That holds whether the workspace is new or has been in use for a while.

The recommendation for customer-managed encryption keys (CMEK) with AWS KMS is to start from a new workspace. Data that already exists stays under Anthropic's key, so an older workspace would keep that earlier data under Anthropic's key instead of yours. A new workspace avoids that split. Choose carefully, because attaching a key to a workspace can't be undone: you can't remove the key from the workspace or replace it.